Logs that sit outside your organization's encryption key might hold words that members typed while searching in Claude Enterprise. This can happen because certain searches, not all of them, place the typed text in the URL of the request. Looking up a project by name is one example. For organizations with customer-managed encryption keys (CMEK), this exception to coverage is called search terms in request URLs.